A reply of "whatever you think is best" does not settle a clarifying question on its own. Claude is instructed to respond to it with a recommendation and then obtain the user's explicit confirmation of that recommendation. The rule applies in Phase 3, Clarifying Questions, of the `/feature-dev` command, the guided workflow in the Feature Development Plugin from the anthropics/claude-plugins-official repository on GitHub.